**Go, Java, Ruby, and C# accumulator helpers compared with Python, TypeScript, and PHP**

The Go, Java, Ruby, and C# accumulator helpers for Claude Managed Agents event deltas (beta live text previews) do two jobs. They handle the content-block `index`, and they key the accumulating preview by the event's `id`. In C# and Go those fields are written `Index` and `ID`. The Python, TypeScript, and PHP helpers leave the keying to the application: the developer maintains a map from event `id` to preview and folds each delta into the matching entry.